Michael Moore argues in Anthropic's "Seven security projects for defenders to start now" that flexibility matters as much as hardening. If infrastructure is defined in code and built from known-good images, a team can replace a suspect host instead of cleaning it, once the evidence needed to investigate has been captured. If credentials are short-lived and rotation is automated, they can be rotated quickly, while signing keys, CA roots and secrets held by third parties need separate planning. He also advises building and testing emergency switches, such as cutting off a vendor's access, disabling a feature or running a service in a degraded mode.